`sandbox.credentials` is the Claude Code setting that declares the credential files and environment variables to protect from sandboxed commands. It is an object with the keys `preset`, `files`, `envVars`, `allowPlaintextInject`, `awsPairs`, and `sigv4`. Each entry names a file `path` or a variable `name`, plus a `mode`. The setting is unset by default, and then only the common credential locations that Claude Code hides by default are protected. The `preset` key controls that list.